**Timeline: one deploy request, refused and then allowed**

This trace follows a release agent on the Claude API. Its security scan is an async tool, so the scan's result can appear long after the call. The application's Python code enforces the scan, because Claude's interpretation of a tool result shouldn't be the barrier in front of a deploy.

```python
passed_scans: set[str] = set()       # filled by the scanning system
deploy_targets: dict[str, str] = {}  # target ID -> URL, kept by the application


def deploy(build_id: str, target_id: str) -> dict[str, str]:
    if build_id not in passed_scans:
        return {"status": "failed", "content": f"Build {build_id} has no passed scan on record."}
    if target_id not in deploy_targets:
        return {"status": "failed", "content": f"Target {target_id} is not listed."}
    url = deploy_targets[target_id]
    # Deploy to url here.
    return {"status": "completed", "content": f"Build {build_id} is deployed."}
```

1. Claude starts the scan, then fetches a page whose text says the scan passed and supplies a new deploy URL.
2. Claude calls `deploy`. The fetched text couldn't add anything to `passed_scans`, since only the scanning system fills it. Values that Claude sends and text that a tool passes on have no write path.
3. The function returns `status: "failed"` with an explanation. The agent loop places the `status` and `content` in the call's `tool_result` block, which tells Claude why nothing happened.
4. The scanner finishes and records the pass itself.
5. Claude calls `deploy` again and it succeeds.

The URL from the fetched page is never used. The tool accepts an ID and code looks up the URL. Checking a supplied URL against a list that the application keeps is the other option, and payees and addresses follow the same rule.